Before a board meeting, the director of a community theater has to compare three design studios side by side. Board members will ask what past clients thought, what each studio charges, what work it takes on, and where it is based.

Clutch, a service for finding agencies and consultants that has a listing in the Claude marketplace, says that every provider profile holds five kinds of detail:

- client reviews
- verified ratings
- pricing
- services offered
- location

Reviews and ratings speak to the board's question about past clients, and pricing, services, and location cover the other three. Because Clutch claims these details for every profile, the director can use the same five headings for any studio that has one. She gets access by selecting "Add to Claude" on the Clutch.co listing.